A food-truck locator is being ported from Python to TypeScript. The developer translates line by line and starts writing a loop to find the text block and decode it, as the old code did.

That loop isn't needed. Both versions use Claude structured outputs with a raw JSON schema (`schema` below), but by different methods. Python calls `client.messages.create()` and decodes the text block itself:

```python
response = client.messages.create(
    model="claude-opus-5-6",
    max_tokens=1024,
    messages=[{"role": "user", "content": "Extract: Taco Luna is at Pier 4."}],
    output_config={"format": {"type": "json_schema", "schema": schema}},
)
truck = json.loads(next(b.text for b in response.content if b.type == "text"))
```

TypeScript calls `client.messages.parse()`, wraps the schema in `jsonSchemaOutputFormat()` from `@anthropic-ai/sdk/helpers/json-schema`, and reads a result that is already parsed:

```typescript
const response = await client.messages.parse({
  model: "claude-opus-5-6",
  max_tokens: 1024,
  messages: [{ role: "user", content: "Extract: Taco Luna is at Pier 4." }],
  output_config: { format: jsonSchemaOutputFormat(schema) }
});
console.log(response.parsed_output);
```

For an imported or generated schema, `parsed_output` is typed as `unknown`.